**Last week I flipped Teammate mode to `in-process` in Claude Code to get past a deny rule error. I thought that was a one-session thing, but my split panes never came back. Why?**

The change persists. `/config` saves your **Teammate mode** choice to your user settings, so any later session that takes `teammateMode` from user settings starts its agent team teammates in-process as well.

To get split panes again in a later session, run `/config` and set **Teammate mode** to whichever value you used before: `auto`, `tmux`, or `iterm2`. The original error, `cannot be handed to a teammate intact`, concerns split-pane teammates and command-line deny rules, and its text suggests removing the rule or moving it to `permissions.deny` in settings.